An online learning platform grades programming assignments with an agent that runs each student's test suite. The service calls Claude Sonnet 5.5 on Amazon Bedrock (bedrock-runtime) through Converse, and students wait in silence until the tests complete. The developer wants the agent to respond to questions in the meantime.

Async tools on the Messages API solve the silence. The application answers the test call at once with a `tool_result` whose `status` is `"running"`, declares the wait tool in `tools` so Claude can pause when it has nothing else to do, and sends the outcome later. Claude Sonnet 5.5 is supported on bedrock-runtime, but two limits apply there. Async tools work through InvokeModel only, so the Converse calls have to move to InvokeModel. They are also unavailable in AWS GovCloud, which means the grading service has to run outside it to use them.